Under `auto`, a Claude Managed Agents permission policy that needs Go SDK 1.72.0 or newer, a tool call can be held until the application approves or refuses it. The reply is written in the same event loop that consumes the session's streamed events. For runs that have no human watching, that loop should reply `deny`, and it should never approve every paused call with `allow`.